**Where does the search for an EFS-eligible customer run?**

It runs on the platform's own systems. A company that serves Claude through Amazon Bedrock downloads Anthropic's newest eligibility list and searches it for the customer who wants Enterprise Frontier Safeguards (EFS); Claude Platform uses an identical check. Help comes from the Anthropic account team, which can supply a script and is the contact when no match appears. The list's ID, size and hash come from the Python SDK's beta method `eligibility_lists.list`:

```python
import anthropic

client = anthropic.Anthropic()
page = client.beta.user_profiles.eligibility_lists.list(
    policy="efs_edc_20261119",
    limit=1,
)
for version in page.data:
    print(version.id, version.file.size_bytes, version.file.sha256)
```